App credentials are saved automatically when an Owner on a Team or Enterprise plan uses the guided setup to connect GitHub Enterprise Server to Claude Code. The storage happens as the instance redirects back to Claude, after the Owner has reviewed a pre-filled manifest and clicked **Create GitHub App**. The click that opens that manifest on the instance is **Continue to GitHub Enterprise**.